**Q: All my gateway pods are up after the forward proxy change. Can I report the Helm MCP tunnel (Claude Enterprise) as verified?**

Pod status covers one of three conditions. A Helm install passes this check when all of these hold:

- Every gateway pod shows `2/2` in the `READY` column.
- The tunnel client's `relay authenticated` log lines, which show that Anthropic accepted the connect token, list your route names.
- The tunnel client's log contains no `at capacity` line.

```bash
kubectl -n mcp-tunnel get pods -l app.kubernetes.io/component=gateway
kubectl -n mcp-tunnel logs -l app.kubernetes.io/component=gateway -c tunnel-client --prefix --tail=-1 |
  grep -E "relay authenticated|at capacity"
```

Replace `mcp-tunnel` if your install has another name. After all three hold, test the tunnel with a tool call.